Searching a catalog for a capability that none of its tools offers is a normal outcome in the Claude API. The tool search tool, which looks through deferred tool definitions on Anthropic's servers, runs to completion and reports no error code or error message. The sign that nothing matched is in the search results: the `tool_search_tool_result` block contains a `tool_search_tool_search_result` whose `tool_references` array has no entries.